"Other models are less warm, just straight to the point, not really conversing with the person," said Yasser Elsaid, contrasting them with Claude, which he found more conversational, more detailed and apt to close with questions checking whether the problem was solved. Elsaid founded Chatbase, whose side-by-side model comparison tool for customers showed Claude to be the stronger conversationalist, in the account given by Anthropic's case study. No particular Claude version is identified there.